A platform engineer at a manufacturer hears that the order-intake agent has finally met its target in testing. Moving it to the real systems is now her job, and she wants to know what that involves.

Step 09 of Anthropic's forward deployed engineering (FDE) playbook (December 2026) starts once the agent clears the bar on the golden dataset, its set of real cases with expected outputs. The build team deploys the MCP servers, containers and agent runtime to production and repoints each tool at production systems of record with production credentials. It integrates surrounding systems such as ticketing or document stores, implements the trigger workflow that starts the agent, deploys the agent UI, and implements the agent identity, access controls and entitlements agreed in the acceptance criteria. The playbook then recommends a production smoke test to confirm the agent reaches every tool and can complete a case.